An instructional coach is tired of notes that label children without saying what they actually think. She asks how Anthropic's `k12-check-for-understanding` skill, which builds short formative math checks, describes students who give a wrong answer.

The skill requires asset-based language in both of its output files and in every chat message. Eight words are banned: "weak," "fragile," "can't," "behind," "deficient," "low," "struggling" and "failing." Swapping in a softer label does not satisfy the rule, because the skill calls for reframing with specificity rather than euphemism. Its own example comes from fractions. Claude is told not to write "fragile understanding of denominators" and to write "treats the denominator as a count of parts rather than the size of each part." The second wording names the student's current idea about denominators, which is the detail the coach wants to see.